During a code review of a Claude Managed Agents (beta) integration, two findings point to the same cause: agent objects that were used for one run and then orphaned, and creation latency paid on every invocation for no benefit. An agent is a persisted configuration meant to be made once and referenced by many sessions. Both symptoms appear when the per-run code begins with `agents.create()`.